Claude Opus 5.5 was run at several effort levels on Anthropic's SWE-bench Pro coding subset on September 19 to 20, 2026, with two runs averaged at each of `low`, `medium`, and `high`. Taking `high` as the baseline, the model's default, `medium`, scored about 2.5 points lower and cost about 70% as much per task. At `low`, the score fell about 8 points and the cost per task was about a third of the baseline.